The "Quick Probes" in the Zoom plugin's Web Component View runbook (Anthropic's knowledge-work-plugins repository) are three short tests for a Zoom Meeting SDK integration. The first checks that init/auth, meaning SDK initialization and authentication, succeeds before any join/start attempt. The second checks that the join/start flow completes once on the target platform without stale state. The third checks that the core media controls for audio, video and share respond to expected events.